After moving from Claude Fable 5 to Claude Fable 5.1, a youth soccer league's parent chatbot started replying to some fixture questions without consulting its schedule lookup tool. The bot runs at the `low` effort level, and most chat turns are small talk or simple rules questions.

The shift is expected at that setting. At `low` effort, Claude Fable 5.1 calls search or retrieval tools less readily than Claude Fable 5 does, and it is more inclined to answer from memory.

Raising effort for the entire conversation is not the only option. Effort can be changed mid-conversation, and in some cases the simplest fix is to raise it only for the affected turns. Here that means the turns where a parent asks about kickoff times or fields, while the remaining turns stay at `low`. In other cases, a system prompt nudge toward verification helps.